A property manager has 34 lease files to convert, and one scanned lease is 62 MB. Before starting, he wants to know whether he can send the whole folder at once.

With Unstructured Transform, a plugin in the Claude marketplace that turns documents into structured data, two limits apply. Each request handles up to 10 files, and each file can be up to 50 MB. His 34 leases exceed the file count for a single request, so they need at least four requests, for example three of 10 files and one of 4. The size limit is counted per file, which puts the 62 MB scan over the line regardless of how few other files share its request.